The `/security-review` command in Claude Code and the Claude Code security review GitHub action check for the same common vulnerability patterns:

- SQL injection risks, which are potential database query vulnerabilities.
- Cross-site scripting (XSS), meaning client-side script injection vulnerabilities.
- Authentication and authorization flaws, which are issues with access control.
- Insecure data handling, covering problems with data validation and sanitization.
- Dependency vulnerabilities, meaning known issues in third-party packages.

These checks complement existing security practices and manual code reviews.